An onboarding bot at a manufacturing company invites new hires to the company's Claude Enterprise organization. After IT turned on automatic account creation from the company login system, every invitation attempt began failing with status 400.

That response is expected from the Admin API under single sign-on, where writes are refused for whatever the identity provider controls:

| The identity provider | Operation that returns 400 |
| --- | --- |
| Provisions users automatically (JIT or SCIM) | Invite creation |
| Manages roles (advanced SSO or advanced SCIM provisioning) | Role updates |
| Manages membership (SCIM provisioning) | Member removals |

The bot has hit the first row. Since the identity provider now provisions users, the invitation step can be dropped. Its developer should also find out whether the provider manages roles or membership, because any role-change or removal calls would then return 400 too.